# How to list MCP tool names with the Claude Agent SDK

Writing an `allowedTools` list or an MCP permission rule requires the full names of the tools. An MCP (Model Context Protocol) server's own documentation is one place to learn what it offers, and asking Claude to list the server's tools is another. To read the names in code, inspect the `tools` array of the `system` init message.

**Step 1. Catch the init message and keep the names that begin with `mcp__`.** In TypeScript:

```typescript
import { query } from "@anthropic-ai/claude-agent-sdk";

const options = {
  mcpServers: {
    // your servers
  },
};

for await (const message of query({ prompt: "...", options })) {
  if (message.type === "system" && message.subtype === "init") {
    const mcpTools = message.tools.filter((name) => name.startsWith("mcp__"));
    console.log("Available MCP tools:", mcpTools);
  }
}
```

Python tests `isinstance(message, SystemMessage) and message.subtype == "init"` and then filters with `[t for t in message.data.get("tools", []) if t.startswith("mcp__")]`.

**Step 2. Read each name.** The format is `mcp__<server-name>__<tool-name>`, and the middle part comes from the name you registered, such as the key in `mcpServers`. Expect `mcp__github__list_issues` for a `github` key. For a key of `my.server`, expect `mcp__my_server__list_issues`, because an underscore takes the place of characters such as dots and spaces. A middle part starting with `plugin_` is the plugin-scoped name of a server that a plugin provides.

**Step 3. Allow for gaps.** Claude Code emits the init message after the first-turn connection wait for servers in `options.mcpServers`. The array includes servers connected by then and servers with a cached tool list. Any other server that has not connected contributes no names.

**Step 4. Copy the full names** into `allowedTools` or your permission rules.